**CLI tools versus MCP servers in Claude Code**

CLI tools such as `gh`, `aws`, `gcloud`, and `sentry-cli` are more context-efficient in Claude Code than MCP servers. They add no per-tool listing to the context, and Claude can run CLI commands directly. This holds even though MCP tool definitions are deferred by default. When a command-line tool is available for the job, prefer it over an MCP server.